A shopping assistant fetches product pages from retailers' sites. Hoping Claude will weigh them more heavily, the developer plans to paste each fetched page into a `role: "system"` entry in `messages`.

That is the wrong container in the Claude Messages API. A mid-conversation system message is treated as coming from the application operator, and system instructions take precedence over the user's when the two conflict. The only input to relay through one is from the conversation's own end user. Tool output, retrieved documents and other third-party content belong in `tool_result` blocks, which answer Claude's `tool_use` calls. The retailer's page goes back like this:

```json
{
  "role": "user",
  "content": [
    { "type": "tool_result", "tool_use_id": "toolu_01", "content": "Trail shoe, sizes 7 to 12, in stock." }
  ]
}
```